The Get Service Account Workspace Member endpoint of the Claude API has a specific rule for the default workspace. When the service account has no explicit membership there, the endpoint returns the implicit membership, marked `implicit: true`. When the service account was explicitly added to the default workspace, the endpoint returns that explicit membership, along with the role that was assigned to it.